Step 4 of the `restock` skill in Anthropic's Small Business plugin is titled "Make it a rhythm." It tells Claude to offer a recurring calendar block for the reorder decision, under two conditions: Google Calendar is connected, and the owner found the restock useful. The offer is made once. On a no or on silence, Claude is to drop it. The skill's reason is that reordering works far better as a rhythm than as a fire drill.